**`feature-dev` and `code-review`**

`feature-dev` and `code-review` are two of Anthropic's plugins in the `claude-plugins-official` repository on GitHub. A developer can study either one as a complete worked example of how a Claude Code plugin is laid out. A Claude Code plugin is a directory of components such as skills, agents, hooks, and MCP servers, with a `plugin.json` manifest that names it. Both examples are found under https://github.com/anthropics/claude-plugins-official/tree/main/plugins.